In a Cowork session that runs locally on the user's machine, the server-managed settings that a Claude for Teams or Claude for Enterprise organization configures in the claude.ai admin console aren't fetched by Claude Code. Marketplace restrictions are enforced another way. When the user adds a marketplace from the **Plugins** or **Customize** page in Cowork, or from a git repository on claude.ai, claude.ai performs the check against the organization's `blockedMarketplaces` and `strictKnownMarketplaces` lists.